**Q: Besides the egress rule on the runner VM, we have a firewall outside the VM. How can I tell whether that one works?**

Reuse `egress-check.sh`, the script that tests outbound paths for Claude Code runners behind the self-hosted Agent Proxy (public beta). Turn the outside firewall's outbound rules on for your throwaway VM, then run the script there as root, which the runner egress rule lets through.

These lines should end in `is blocked`:

* `outside IPv4`
* `outside IPv6`
* `ping to 1.1.1.1`
* `internal upstream`

The `Anthropic API` line should also end in `is blocked`, unless direct API access is open. When you test the egress rule itself, leave these outside outbound rules off the throwaway VM so that only the rule blocks traffic.